Anthropic Skills and custom Skills are the two sources of Agent Skills, the folders of instructions, scripts, and resources that extend Claude. In the Messages API they integrate identically: each requires code execution, each is declared with the same `container` structure, and each runs in the same execution environment. What separates them is only their origin and the way they are managed.